**`POST /v1/messages` (Claude Messages API)**

`POST /v1/messages` is the Claude API endpoint that creates a message. The caller sends a structured list of input messages containing text, images, or both, and the model generates the next message in the conversation. The endpoint handles single queries, and it also handles multi-turn conversations in a stateless way: the earlier turns are supplied in the request's `messages` parameter.

```
POST /v1/messages
```